**Q: What do I get out of the box with Claude Managed Agents? Trying to figure out which tools I still need to build myself.**

The prebuilt toolset, `agent_toolset_20260401`, contains eight tools: `bash`, `read`, `write`, `edit`, `glob`, `grep`, `web_fetch` and `web_search`.

Grouped by purpose, `bash` runs shell commands. `read`, `write` and `edit` work on files. `glob` matches files by pattern and `grep` searches text with regexes. `web_fetch` retrieves the content at a URL, and `web_search` searches the web.

For a capability outside those eight, Managed Agents has two other tool types: MCP tools (`mcp_toolset`), exposed by connected MCP servers, and custom tools, which your own application runs.